After three days at a trade show, Anand opens the launch channel in Slack and finds hundreds of messages: decisions, status updates and copy changes. As the product marketer, he needs to know what is waiting on him, and scrolling from the top would take the morning.

Claude Tag can recap the channel. The useful habit is to bound the request with a time window and to name what the recap should cover:

```text
@Claude catch me up on this channel since Monday: what got decided, what's still open, and anything waiting on marketing.
```

"Since Monday" limits the recap, so it comes back in a shape Anand can check against the messages. He posts the prompt in the campaign channel itself, and the result lands in that thread. No connection to an outside tool is needed, because recaps work on Slack content alone.